**Self-hosted Claude Managed Agents on Kubernetes: steps for workload identity? Anything extra on AKS?**

The server chart passes no AWS, Google Cloud, or Azure variables, so the cloud credential comes through a service account:

1. Create a service account with your cloud's workload identity annotation. The chart's `values.yaml` names the annotation to use.
2. Set `server.serviceAccountName` to the name of that service account.
3. On Azure Kubernetes Service (AKS) only, also set `server.azureWorkloadIdentity` to `true`.

The first two steps are the same for all three clouds, apart from which annotation you apply. The third is the extra one for AKS: naming the service account isn't the whole setup there, and the `server.azureWorkloadIdentity` flag has to be set as well.